**What does Pensive give instructors, apart from a grader?**

Anthropic's case study lists five instructor offerings on Pensive's Claude-powered platform. AI grading, which halves reviewing time, is one. Alongside it are calibration systems that align the AI's grading with the instructor's preferences. Classroom analytics provide real-time visibility into student progress. Interactive PDF transformation turns static assignments into dynamic worksheets. Finally, customizable AI policies enforce academic integrity standards. Taken together, these cover grading, monitoring of a class, preparation of materials and control over how the AI teaching assistant deals with students.